Noor keeps a community radio station's website running as a volunteer. Each update means installing packages, running the build, launching a home-made image-resizing script and committing the result. She assumes an AI assistant can only tell her the commands, leaving her to type them.

Claude Code can run them. Starting `claude` in a directory gives it access to the user's terminal, which means any command the user could run. That covers build tools, git, package managers, system utilities and scripts. If Noor can do something from the command line, Claude can do it too.

She opens a terminal in the site's folder, runs `claude` and asks it to update the packages, resize the new photos with her script and run the build. Claude Code executes the commands, and their output informs Claude's next decision.